**The `db-reader` subagent pattern in Claude Code**

`db-reader` is an example Claude Code subagent for read-only database queries. Its frontmatter grants only Bash and attaches a `PreToolUse` hook, so `./scripts/validate-readonly-query.sh` runs before every Bash tool call executes:

```yaml
---
name: db-reader
description: Execute read-only database queries
tools: Bash
hooks:
  PreToolUse:
    - matcher: "Bash"
      hooks:
        - type: command
          command: "./scripts/validate-readonly-query.sh"
---
```

The script blocks commands that contain common SQL write keywords, but other writes pass through. For that reason the subagent should connect with a read-only database user.